Every Friday, a local-news site asks its AI agent to go through the meeting minutes of seven town councils and write one digest. The agent reads them in sequence in a single long loop, and the longest set of minutes alone eats most of its context.

Two signals here point to a multiagent session in Claude Managed Agents (beta), where a coordinator agent delegates to other agents within one session. First, the work splits into independent pieces: several sources to research, many files or records to process, anything shaped like "look into N things, then summarize." Second, one piece would fill the agent's context with reading. Either one is reason to prefer a multiagent session over a single-threaded loop.

The smallest setup is a `multiagent` block whose only roster entry is `{"type": "self"}`, letting copies of the agent each take one council. Dynamic workflows should be enabled as well.